The Informatica Catalog Discovery MCP server gives AI agents three abilities, according to its listing in the Claude marketplace. Agents can search the Cloud Data Governance and Catalog (CDGC) catalog, using either natural language or structured keyword queries. They can also retrieve comprehensive metadata about an asset, and they can understand the relationships between data assets.